**Editing exercise: rewriting an agent's closing message for a reader who wasn't there**

An agent finishes a long debugging job. Compare two invented openings for its final report.

> Draft A: "P2 fixed via the dual-path approach; see the RCH note; the remaining flake is unrelated."

> Draft B: "The checkout page no longer times out. A database query ran once for every cart item. I replaced it with a single query. One test still fails occasionally, and the cause is separate from this bug."

Draft A assumes that the reader watched the work. People who read a Claude Fable 5.2 report after long agentic work usually haven't seen the tool calls or files behind it, so the message must be understandable alone.

Anthropic's "Communicating clearly" system prompt text for Claude Fable 5.2 names the qualities that separate the drafts:

- **Order.** The main points come within the first few sentences. Sentences disclose information progressively, and line 1 never depends on an idea that only becomes clear at line 12.
- **Vocabulary.** Words are plain, and labels invented during the work, such as "P2" and "RCH", are replaced by what they stand for.
- **Sentences.** They are complete and mostly follow ASD-STE100 Simplified Technical English: short, active, one idea each, with one consistent word per thing.
- **Layout.** Connected ideas go in flowing prose, and bullets are reserved for separate items.
- **Selection.** Unneeded detail stays out unless requested, while key context stays in.

In Anthropic's tests on agentic tasks, this text produced less dense final reports with fewer semicolons, and on workflow automation tasks it produced shorter sentences. The starting point was already good: early testers placed Claude Fable 5.2's writing above Claude Fable 5.1's and near Claude Opus 5.5's in clarity.